`client.joinMeeting` connects an `RTMSClient` (from `@zoom/rtms`) to a meeting in the Zoom plugin's example of RTMS, Zoom's SDK for live transcript streaming. It takes `meetingUuid`, `streamId` and `serverUrl`, set here to `wss://rtms.zoom.us`. After connecting, `client.on('transcript', ...)` delivers each event, with the speaker in `data.speakerName` and the words in `data.text`. The plugin, part of anthropics/knowledge-work-plugins, suggests AI sentiment analysis, live captions and compliance logging as uses.

```javascript
await client.joinMeeting({
  meetingUuid: meetingUUID,
  streamId: streamId,
  serverUrl: "wss://rtms.zoom.us"
});

client.on('transcript', (data) => {
  console.log(`[${data.speakerName}]: ${data.text}`);
});
```